**Q: I've worked with HubSpot for years, and I'd expect the lead-triage skill to read "Last Activity Date" from something like `hs_last_activity_date`. Is that the field it uses?**

No. According to the HubSpot reference for the lead-triage skill in Anthropic's small-business plugin, there is no `hs_last_activity_date` on the HubSpot contact object, and the skill tells Claude not to look for one. The contact field that HubSpot labels "Last Activity Date" is `notes_last_updated`.

The skill uses `notes_last_updated` for its recency penalty, which is subtracted from a lead's composite score when there was recent activity: −25 for under 24 hours ago, −10 for 1–3 days, −5 for 4–7 days and 0 for more than 7 days.